`zoom-video-sdk` is where the `zoom-general` routing skill sends a developer who wants to build a custom video UI or session app. For that intent, `zoom-general` marks both the Meeting SDK and REST meeting links as wrong routes. It also sets a limit: `zoom-video-sdk` should be used only when the user is building a custom session product rather than a Zoom meeting. Both skills belong to the partner-built Zoom plugin for Claude in the `anthropics/knowledge-work-plugins` repository.